**I've built a classifier on Claude and so far I only track whether the labels are right. What else should I measure?**

Two key metrics are 95th percentile response time and cost per classification. The first is the time within which 95% of requests finish, so it reflects speed. The second is what each classification costs you.

Those were the two metrics in the reference answer to an evaluation question in the Claude Cookbook guide "Retrieval augmented generation" (July 2, 2024). The answer generated by Claude 3 Haiku added others, including F1 score and consistency, and the Claude 3.5 Sonnet judge treated those as supplementary.